**Q: Where does pptx-author put the finished deck, and how does my pipeline find it?**

The pptx-author skill in Anthropic's financial-services repository, which builds PowerPoint files in headless managed-agent sessions, has an output contract with two parts. First, Claude is told to write the deck to `./out/<name>.pptx`, and to create the `./out/` directory if it does not exist yet. Second, Claude is told to return the file's relative path in its final message. That returned path is what lets the orchestration layer collect the file, so the final message is the place to look for the deck's location.